**Postmortem: spend rose after context editing was enabled on two Claude API agents**

*What happened.* A team runs a short lookup agent and a long research agent on the Claude API. To cut spend, it enabled context editing, which clears old tool uses or thinking, on both agents with a low trigger. The research agent's bill increased and the lookup agent gained nothing.

*Cause on the research agent.* The low trigger made clears happen almost every turn, and each clearing pass rewrites the cached conversation, which works against prompt caching. The premise was also mistaken. Context editing exists to make room in the context window and is not a savings lever. In the run measured for Anthropic's platform docs, it cost more than it saved.

*Cause on the lookup agent.* Its loop ends before results accumulate. Loop hygiene levers (context editing, compaction, client-side pruning and subagents) are relevant only to deep loops with bulky, growing results. Short loops never trigger them, which leaves the extra machinery as overhead.

*Actions.*

- Remove context editing from the lookup agent.
- Keep it on the research agent only as a way to free window space. Raise the trigger so that clears are rare, and let them happen in a few large batches.
- Set `clear_at_least`, the minimum amount that a clear must remove, so that a clear is skipped unless it is worth the cache write.
- Evaluate compaction, the server-side summarize-and-continue edit, for the research agent alone. It pays only in sessions long enough to need it: in the runs measured for the platform docs, it removed roughly a third of the bill on the long run and nothing on the short one.